**`mount_path`, `mountPath`, `MountPath`**

`mount_path` is the field on a Claude Managed Agents session's memory-store resource that returns the exact directory where the store is mounted in the sandbox. Java and PHP spell it `mountPath`, while C# and Go spell it `MountPath`. A memory store is a beta collection of text documents that persists between sessions. Read the location from this field and do not construct it in your own code. On Amazon Bedrock, the agent reaches a store through memory tools that the service runs, not through a directory mounted in the sandbox.